A QA engineer has Claude run her test suite many times a day. Plain `npm test` goes through without a prompt, but when Claude prefixes the command with an environment variable, a prompt appears:

```
FOO=bar npm test
```

She runs Claude Code with Bash sandboxing, which has the operating system restrict where shell commands write files and which hosts they contact, and she has auto-allow turned on. Auto-allow approves most sandboxed Bash commands with no prompt, but commands that set a variable first are one of its exceptions. Claude Code can still ask about or block such a command even though it runs inside the sandbox. The prompt on `FOO=bar npm test` comes from the leading `FOO=bar` assignment, so she can expect the same for other commands written in that shape.